**Read versus inferred: how smb-onboard weighs website evidence**

When Claude reads a business owner's website under the smb-onboard skill, part of Anthropic's Small Business plugin, it is told to distinguish what the site states from what it merely suggests. The skill's website-research reference gives the rule in bold: "Do not infer anything the site doesn't actually say." Guesses and facts must stay separate in whatever Claude shows back to the owner, and Claude should say when something is inferred rather than read.

| Evidence on the site | How the skill treats it |
|---|---|
| "prices start at USD 200" printed on a pricing page | A fact |
| "Looks premium," judged from a photo | A guess |
| Staff photos, "our team" wording, a count of locations | A cross-check on the owner's answer about team size |
| Colors recurring in the site's CSS or repeated markup | Extractable brand colors |
| A palette drawn from one photo | Not to be invented |

Price positioning is one field where inference is expected. Claude places the business as premium, budget or mid-market, but it infers that category rather than guessing a number. The result feeds the plugin's proposal and marketing skills.

Team size is held to a different limit. The signals on the site can be compared with what the owner says in the interview, but they never replace that answer.

Brand extraction relies on structure. Claude is told to take the two or three colors that actually recur, usually in a header, a button or a logo background, along with any font-family that the page's own stylesheet declares.